An administrator has just changed her organization's server-managed settings for Claude Code in a way that needs security approval, and she wants to know when developers will be asked. In Claude Code v2.1.246 and later, the approval dialog does not appear during `claude install` or `claude update`. Those commands run with the settings each developer last approved, and the dialog shows up in the next interactive session.

She should check one exception first. If the organization's startup configuration waits for the settings fetch, for example by setting `forceRemoteSettingsRefresh`, the dialog still appears during both commands. Because the dialog needs a terminal on stdin, an install run from a pipe, such as `curl -fsSL https://claude.ai/install.sh | bash`, still fails in that configuration with `Raw mode is not supported`.